Seed-catalog copy at a garden supplier is written by direct requests through Amazon Bedrock (bedrock-runtime). The developer plans to hand bulk rewrites to Managed Agents on Amazon Bedrock and worries that the current model will lose its thoroughness control in the move.

That control is the effort parameter, which sets how many tokens Claude spends, and model coverage carries over. The Messages API effort list for Amazon Bedrock (bedrock-runtime) matches the Managed Agents effort list for Amazon Bedrock, 17 models in each:

- Claude Fable 5.2, 5.1 and 5
- Claude Mythos 5.2 and 5.1
- Claude Opus 5.6, 5.5, 5, 4.8, 4.7, 4.6 and 4.5
- Claude Sonnet 5.6, 5.5, 5 and 4.6
- Claude Haiku 5.5

Replace the request's `output_config.effort` with `effort` on the agent's model object or a session's model override. Set it explicitly, because for some models the Managed Agents default differs from the Messages API default.